After a turn is cut off in the middle of a block and then resumed, the new response sends that block's output a second time. In the Anthropic Python SDK this concerns `client.beta.messages.stream()` under the `resumption-2026-10-08` beta with `resumption` enabled. Reading text through `.text_stream` avoids duplicates, since it leaves the repeated events out. Those events are identified by `replayed` being `True`.

```python
for text in stream.text_stream:  # replayed output is skipped
    print(text, end="", flush=True)
```